**Q: Does the Clio plugin for Claude have tools for following a running conversation, answering approval requests, or stopping it?**

Its tool list includes five tools for live conversations and approvals:

- `get_live_conversation`
- `get_live_conversation_event`
- `respond_to_interruption`
- `list_approval_keys`
- `stop_conversation`

The plugin's listing in the Claude marketplace describes the related behavior. When a user hands a harder question to Vincent, Clio's legal AI agent, Claude shows its progress and asks the user before Vincent takes any step that needs approval. Vincent also asks before it creates or changes a record, and Claude puts that request to the user.